# Decision Guide: Do Claude Managed Agents Webhooks Fit This Project?

Claude Managed Agents webhooks notify an application's HTTPS endpoint when a major event happens, for example when an agent session reaches its budget or terminates. Four questions about platform, release stage and data handling show whether the feature is open to a project.

**1. Which platform will the project call?**
The Claude API and Claude Platform on AWS both provide webhooks through the Managed Agents API. Either choice comes with beta status for all models.

**2. Can the project depend on a beta feature?**
Webhooks are in beta on every model. Moving the agent to a newer or older supported model does not change the release stage, so this question has one answer for the whole model list.

**3. What is the zero data retention status?**
Zero data retention (ZDR) is a data-handling arrangement for which each feature is either eligible or not. Managed Agents, webhooks included, is not eligible. One exception exists: self-hosted Managed Agents under Legacy ZDR. A deployment has to be both self-hosted and under Legacy ZDR to match that exception.

**4. What is the HIPAA status?**
Managed Agents is not eligible for HIPAA. The status covers every Managed Agents sub-feature, so webhooks share it with the rest of the product.

| Question | Answer for Managed Agents webhooks |
| --- | --- |
| Platforms | Claude API, Claude Platform on AWS |
| Release stage | Beta on every model |
| ZDR | Not eligible, except self-hosted Managed Agents under Legacy ZDR |
| HIPAA | Not eligible, for all sub-features |